Rafael spent an afternoon writing down what his game-server team wants flagged in pull requests. The next automated review reads as though none of that guidance existed, at the top level or in any folder, and he suspects a typo in his file.

With Code Review, the Claude Code feature that reviews GitHub pull requests, that guidance lives in `REVIEW.md` files, and the **Claude Code Review** check run can carry messages about how they were handled. Rafael's says the instructions "were not applied to this review: branch protection could not be confirmed".

This message means the review skipped every `REVIEW.md`, both the root file and those in subdirectories. The stated cause is unconfirmed branch protection. It differs from the message about a default branch "not protected against direct pushes", under which the root file is still read.